**A code reviewer that takes the long way round**

A review tool built on the Claude API might return paragraphs about how it read the diff before naming the line to fix. Those paragraphs are output tokens that the engineer waits through. The prompt can instead describe the desired reply, preferably with a sample, and place the fix at the top where the engineer will act on it. This technique is called specifying the output shape. It carries a risk, since a compact reply may omit findings the review required, and an eval run is how to detect that.